Deciding which members can use Claude's add-ins in Excel, PowerPoint, Word, and Outlook is a different question from whether Claude may coordinate between those apps. Team and Enterprise owners handle the coordination question under Organization settings, Products, Office Agents. For access to the four Claude add-ins themselves, admins can use the Microsoft 365 Admin Center.